With a weekend hackathon half over, a student wants her campus-events bot to look up what is on a given day, and she needs the fewest possible steps between a Python function and a finished answer.

The Claude SDK's tool runner, which drives the request-and-execute loop itself, takes three steps. First, write each tool as a function. Second, hand the list of tools to the runner method, `client.beta.messages.tool_runner()` in Python (part of the beta messages namespace). Third, collect the final message after the loop has completed.

```python
import json

import anthropic
from anthropic import beta_tool

client = anthropic.Anthropic()


@beta_tool
def list_calendar_events(date: str) -> str:
    """List all calendar events on a given date.

    Args:
        date: Date in YYYY-MM-DD format.
    """
    return json.dumps({"events": [{"title": "Robotics demo"}]})


final_message = client.beta.messages.tool_runner(
    model="claude-opus-5-6",
    max_tokens=1024,
    tools=[list_calendar_events],
    messages=[{"role": "user", "content": "What is on March 30, 2026?"}],
).until_done()
```

The `@beta_tool` decorator makes the function runnable, and `.until_done()` yields the final message.